Omar's service assembles the agent's configuration as JSON text from a template, and a stray comma occasionally slips in. He wants to find out immediately when his configuration isn't being used.

Version 0.3.330 of the Claude Agent SDK for TypeScript made two changes that help him. First, `query()` was changed to fail with an error when `settings` is a JSON string that doesn't parse, so the stray comma now surfaces as an error that he can catch.

Second, the release added a `system/informational` warning tagged `settings_not_in_effect`. It appears when `settings`, or a user, project or local settings file, fails validation and is not in effect. Omar catches the error from `query()`, and he also watches the session's messages for that tag and writes each occurrence to his service log.